The operations manager of a HIPAA-ready Claude Enterprise organization finds that colleagues can't use Claude's phone apps. She wants to open access but hesitates, unsure who may do it and whether it alters the organization's BAA, its agreement covering certain Claude features.

The control is the Mobile app restriction setting, under Organization settings > Capabilities > Claude mobile apps. In HIPAA-ready organizations it can be changed by Owners, Primary Owners and users in custom roles with Owner access. If she holds none of those, one of them has to make the change.

Switching options has no effect on which features the BAA covers. Moving from Block all mobile apps to No restriction lets the apps work, but coverage stays what it was.